**The `created_by` field of a Bedrock agent**

`created_by` is a field of the agent object returned by the beta Archive Agent endpoint for Claude Managed Agents on Amazon Bedrock. In the example response it identifies an AWS IAM role through three keys, `arn`, `role_id` and `type`:

```json
"created_by": {
  "arn": "arn:aws:iam::111122223333:role/ExampleRole",
  "role_id": "AROAEXAMPLEID",
  "type": "role_actor"
}
```

The `type` value in this example is `role_actor`, and the ARN and role ID are sample values.